**Choosing a Claude Code hook by the job it does**

Formatting code after an edit is only one use for hooks, the deterministic code Claude Code runs at fixed points in its loop. To stop or alter a risky tool call before it executes, attach a hook to PreToolUse. If a turn should not end until some condition is satisfied, gate it with Stop. For carrying working state through a compaction, which drops much of a long conversation's detail, use SessionStart with the `compact` matcher rather than PostCompact.